A Claude API request can be declined even though the organization has committed capacity left, because going over the regular rate limits still blocks it. Prioritized requests are counted in both places, against the commitment and against the ordinary rate limits. That dual accounting applies to every request assigned to Priority Tier, the legacy service tier that remains usable only under an existing commitment.